On a network with tenant restrictions, parent owners and admins are unable to manage the Claude centralized management console if the parent organization's ID isn't allowed. Setup itself may fail when the child organizations run by the person starting it are missing from the allowed list. Both sets of IDs should be in place, alongside the existing entries, before setup of this Enterprise-plan beta begins. The list is the `anthropic-allowed-org-ids` header.